**I never set effort, and Claude Fable 5.2 thinks before nearly every answer, even short ones. I thought adaptive thinking meant only occasionally?**

What you're seeing matches your effort level. Effort is the parameter that controls thinking depth, and leaving it unset gives you the API default, `high`. At `high` and above, meaning `high`, `xhigh`, and `max`, Claude Fable 5.2 thinks before almost every reply. Adaptive thinking is always on for this model, and sending `thinking: {"type": "disabled"}` returns a 400 error, so turning it off isn't an option. If those short answers take too long or cost too much, send them at a lower effort level.